SEP-2164, titled "Standardize Resource Not Found Error Code", is a Standards Track proposal for the Model Context Protocol (MCP), created on 2026-01-28 and now at Final status. It changed the JSON-RPC error code that an MCP server is told to return when a client asks for a resource that does not exist. The MCP specification of the time recommended `-32002`, and SEP-2164 replaced it with `-32602`, the standard Invalid Params code. As a Final SEP it is a historical record of the accepted design, and the current MCP specification holds the authoritative requirements.